**Q: Is it true that the saas-msa-review skill tells Claude to skip SLA terms for some tools entirely?**

Yes. In Anthropic's claude-for-legal repository, the commercial-legal plugin's saas-msa-review skill says uptime and SLA terms matter only if the business actually depends on the service being up. For a nice-to-have tool, Claude is to skip the category, and the skill's example is not spending negotiating capital on SLAs for a survey tool. Where uptime does matter, it checks the uptime commitment (a percentage or "commercially reasonable efforts"), the measurement period (monthly, quarterly, annual), the remedy (how service credits are calculated, whether capped, whether the sole remedy), scheduled maintenance exclusions, and how credit-as-sole-remedy interacts with the liability cap. Each is compared with the team's playbook position.